**"Bound to a different conversation" 400 on Claude Opus 5.6**

*Same Messages API request, fine on Opus 5.5, 400 on 5.6: "bound to a different conversation". Why?*

Something ahead of a thinking block in your request has changed. Thinking blocks are the parts of a response that hold the model's reasoning, and when you send one back in the history, the API checks that the system prompt, the tools, and the messages before it are unchanged. On Claude Opus 5.6, a Messages API request that fails this check returns the "bound to a different conversation" 400 error by default.

An identical request might succeed on Claude Opus 5.5, which explains why the problem appeared only with the new model. Look through your code for places that edit earlier turns, the system prompt, or the tool definitions mid-conversation.